Built-in and MCP tool calls that pause for approval in a Claude Managed Agents session need something in the Python client to answer them, namely an `ask` branch of their own. That branch has to be added when the client is based on the simple custom tool streaming loop over `client.beta.sessions.events.stream(session.id)`, because that loop as written matches tool calls of type `agent.custom_tool_use` and no others.